The web search toggle, the citations toggle and the speed setting affect Claude prompt caching in the same way: changing any of them invalidates the system cache and the messages cache, while the tools cache stays valid. Enabling or disabling web search modifies the system prompt, and so does enabling or disabling citations. For speed, the trigger is a switch between `speed: "fast"` and standard speed.